Imagine a kitchenware shop whose Claude-based helper answers "something for making pasta at home" with catalog items and nothing more. Under Claude Platform's classification, which looks at what end customers can do, that version is non-promptable. The shop later lets Claude's unrestricted replies appear together with the items. Listings are still returned, yet the addition of those replies makes this shopping assistant a promptable offering.